Fast mode availability varies by model, platform and hosting option, so a setting that worked for Claude Opus 5.5 may not carry over. Before moving to Claude Fable 5.2 or Claude Mythos 5.2, check whether the target model is listed with fast mode where you run it. If it isn't, delete `speed: "fast"` from the requests. Agents in Claude Managed Agents must drop that setting as well when they move to either model.